**Briefing: Anthropic's guide to commerce agents (September 2026)**

*The document.* "A guide to the anatomy of effective commerce agents" is an Anthropic article on the Claude Platform by Ali Shazal and Matthew Koen, dated September 2, 2026. Its intended readers are the engineers and engineering leaders who build commerce agents or other consumer-facing agents. Part 1 treats architecture, Part 2 treats latency and cost, and Part 3 treats production: memory, safety, evals, and scaling the work across an organization.

*The experience behind it.* Anthropic wrote that over the preceding year it had worked with retailers, marketplaces, and travel, entertainment and telecom providers to build commerce agents using Claude. By Anthropic's account, these agents were in production, and enterprise customers using them had seen larger carts and more efficient seller operations. The deployments had a simple architecture in common: Claude in an agent loop, equipped with skills, tools and a strong eval suite.

*The architecture in brief.* One model runs a standard agent loop. It reasons about a goal, explores context, takes actions through tools, learns procedures through skills, asks clarifying questions, and observes results until the goal is accomplished. No intent router sits in front of the model to segment the conversation, and no set of domain-specific agents sits behind it.

*The companion code.* Anthropic also provides a blueprint, the `anthropics/commerce-agents` repository. According to Anthropic, it holds the harnesses, patterns and guardrails that an engineering team needs to get a commerce agent running in days. It includes reference implementations of two agents, a shopping agent and a merchant agent, for retail, travel, telecom and ticketing platforms.